**Which Managed Agents quickstart produces a weekly summary of what changed in a field, and what's its identifier?** I remember seeing one but forgot the name.

You're thinking of Field monitor, the Claude Managed Agents quickstart that scans software blogs for a topic and writes a weekly what-changed brief. It is built for tracking a fast-moving technical field. The identifier is `field-monitor`, and it turns up in two places. It is the quickstart's console key, and it is also the value of `metadata.template` in the frontmatter of the agent definition, `agent.md`:

```yaml
metadata:
  template: field-monitor
```

The human-readable `name` in that same frontmatter is `Field monitor`, with a space and a capital F.